**Q: How does sign-in work in mcp-server-fhir, and what if I'm on a VM with no browser?**

Calling `connect()` with no arguments makes mcp-server-fhir, the FHIR server in Anthropic's `healthcare` plugin, read `FHIR_BASE_URL` and `FHIR_CLIENT_ID` from the environment and run a SMART standalone login with PKCE (Proof Key for Code Exchange). On a desktop it opens the browser and listens on `localhost:53682/53683`.

A headless or VM environment uses manual mode, set with `FHIR_AUTH_MODE=manual`. There `connect()` returns the sign-in URL instead of opening a browser. You sign in through that URL, then finish by passing the pasted callback URL to `connect_complete({callback_url})`. Both tools always prompt.